**Reference: which SDK languages have a Foundry-specific install for Claude in Microsoft Foundry**

Anthropic's client SDKs support Claude in Microsoft Foundry through either a platform-specific package or a client class. The install commands show the difference, and they fall into two groups for the languages covered here.

**The install names no Foundry package.** Python, PHP and Ruby belong to this group.

```bash
# Python
pip install -U "anthropic"
# PHP
composer require "anthropic-ai/sdk" "guzzlehttp/guzzle:^7"
# Ruby
bundle add anthropic
```

**The install mentions Foundry.** TypeScript, C# and Go pull in a package named for the platform, and Rust turns on a feature of the `anthropic` crate.

```bash
# TypeScript
npm install @anthropic-ai/foundry-sdk
# C#
dotnet add package Anthropic.Foundry
# Go
go get github.com/anthropics/anthropic-sdk-go/v2/foundry
# Rust
cargo add anthropic --features foundry
cargo add tokio --features macros,rt-multi-thread
```

Authenticating with Microsoft Entra ID adds requirements in several of these languages:

| Language | Extra step for Entra ID |
| --- | --- |
| Python | `pip install azure-identity` |
| TypeScript | `npm install @azure/identity` |
| Go | `go get github.com/Azure/azure-sdk-for-go/sdk/azidentity` |
| Rust | `cargo add anyhow azure_core azure_identity` |
| Ruby | Pass the client a token provider |

Ruby handles Entra ID differently from the others in the table. The client receives a token provider, and the provider in Anthropic's Ruby example relies on the Azure CLI for its tokens. Install the CLI if you use that provider.